The `best_effort` mode changes what a failed token does to a retry under fallback credit, the Claude Messages API beta that discounts retrying a refused request on another model. Instead of returning the default 400 error, the API serves the answer and charges the normal price. Replace the token string with an object, as in this Python call:

```python
response = client.beta.messages.create(
    model="claude-opus-4-8",
    max_tokens=1024,
    cache_control={"type": "ephemeral"},
    messages=messages,
    fallback_credit_token={"token": token, "mode": "best_effort"},
    betas=["fallback-credit-2026-07-01"],
)
```